Context editing on the Claude API clears stale tool results from an agent's context. Each clear has a price: it costs a write to the prompt cache. For that reason, set it up to clear in a few large batches and avoid many small clears. Fewer clears mean fewer cache writes over the course of the session.